**Separating gateway test tokens from live Claude Code tokens**

Registering a custom-gateway audience as an admin triggers a gateway verification test that mints its own tokens: a probe the gateway has to refuse and a control it has to accept. These appear in Anthropic's Compliance API feed as `ccr_agent_proxy_anthropic_oidc_token_minted` events, alongside the tokens the Claude Code agent proxy mints for live sessions. The probe is tagged "wrong_subject", the control "right_subject", and live-session tokens have no tag. That tag is stored in the `test_mint` field.